Matching a blocked request in the Claude Compliance API feed to its record in the inspection provider's console takes the scan identifier that the Inference hooks endpoint assigned. That value is `reference_id`, available only if the endpoint returned one. Matching on Anthropic's side of the call takes `request_id`, which Anthropic also sent to the endpoint under that name. Both fields are on the `inference_hooks_request_denied` activity listed by `GET /v1/compliance/activities`.